On the train, Wanjiru started a coding session from claude.ai. Back at her desk she wants to continue it in VS Code, and she also needs to find an older conversation that she remembers only by the feature branch it concerned.

Claude Code 2.1.33 (February 6, 2026) added both abilities to VS Code. Support for remote sessions allowed OAuth users to browse and resume sessions from claude.ai, so the feature applies to Wanjiru if she is signed in through OAuth. The same release added the git branch and the message count to the VS Code session picker, the list of conversations to reopen, with support for searching by branch name. She types the branch name into the picker's search and uses the message count to tell a long working session from a brief one.